**Q: Code for reporting progress from an MCP tool handler?**

The `build-mcp-app` skill in the `mcp-server-dev` plugin (anthropics/claude-plugins-official) shows this pattern. Read the `progressToken` that the client put in the request's `_meta`, and send a notification only when that token is not `undefined`:

```typescript
// In the tool handler
async ({ query }, extra) => {
  const token = extra._meta?.progressToken;
  for (let i = 0; i < steps.length; i++) {
    if (token !== undefined) {
      await extra.sendNotification({
        method: "notifications/progress",
        params: { progressToken: token, progress: i, total: steps.length, message: steps[i].name },
      });
    }
    await steps[i].run();
  }
  return { content: [{ type: "text", text: "Complete" }] };
}
```

Each notification carries the token, the current step index as `progress`, the step count as `total`, and the step's name as `message`. Every step runs whether or not a token arrived.